Live onchain data from major blockchains, including Bitcoin, Ethereum, Solana, Arbitrum, Base, BNB Chain and Hyperliquid, can feed Claude's answers to crypto questions. The questions can concern a particular token, a particular wallet, or the current activity of Smart Money. The data comes from Nansen, and the Nansen plugin in the Claude marketplace is what makes it available to Claude, as that plugin's listing describes.